List Mode is a part of the prospect skill in the Common Room plugin, a partner-built plugin kept in Anthropic's knowledge-work-plugins GitHub repository. It qualifies a list that the seller already has. The mode applies when the seller pastes or attaches emails, LinkedIn URLs or domains instead of describing search criteria. The skill names event attendees, webinar registrants and inbound domains as examples of such lists. Its heading in the skill file reads "List Mode: Qualify a List the Seller Brings".